**What to send back after the user clicks a button**

Priya is building an internal dashboard for a logistics firm, where dispatchers watch a Claude agent work and click "Go ahead" or "Stop" on each pending action. She has the buttons wired up but doesn't know what her code should hand back.

In the Claude Agent SDK, approval requests arrive at a callback passed in the query options: `canUseTool` in TypeScript, `can_use_tool` in Python. The callback returns one of exactly two response types, allow or deny.

| Response | Python | TypeScript |
| - | - | - |
| Allow | `PermissionResultAllow(updated_input=...)` | `{ behavior: "allow", updatedInput }` |
| Deny | `PermissionResultDeny(message=...)` | `{ behavior: "deny", message }` |

Priya writes TypeScript, so "Go ahead" maps to an object with `behavior: "allow"` and the tool input, and "Stop" maps to `behavior: "deny"` with an explanatory message. Her Python colleagues return the two result classes instead.